A father reviewing the family phone bill wishes he could shape the plan around the perks his household actually cares about. T-Mobile's offering for this is T-Mix, which gives customers more freedom to personalize their wireless plans and choose the benefits that matter most to them. Anthropic's December 17, 2026 article about T-Mobile said that T-Mix launched nationwide on November 5 and called it a significant evolution in how the company delivers plans and benefits. The article also explained how it was built: T-Mobile brought T-Mix to life in just a few months, with Claude helping engineers work across complex systems and accelerate development. That help mattered because such flexibility takes much more than changing what a plan includes, as thousands of interconnected systems sit behind each customer interaction.